**Q: In Binder Gauntlet the controls get scored at the end as a sanity check, yes? And can I rewrite the prompt?**

No, the controls go first. Binder Gauntlet's design brief, the prompt that starts a run of about an hour of session time on one local GPU, asks Claude to choose a binding site and say why a binder there would be useful. Next it asks Claude to run the reference panel in `controls/` through exactly the screen the candidates will face and write the numbers to `controls/reference-points.md`, "so every later number has something to be read against."

On editing, the guide says to use its prompts unchanged on your first run. On later runs, change the target lines, the constraints and the budget, but keep the structure.